**Q: When a Claude for Manufacturing skill creates a record for another skill, what do I see in the reply?**

A file name and a short table. The plugin's shared reply rules tell the skill to save the full record (a handoff to another skill or a store) where its contract says, or to a file next to the run's other outputs, and to name that file. The table shows the fields a person decides on, under their contract names: the key, the status, and whichever of these the record has:

`fields_missing`, `data_complete`, `decided_by`, `decided_at`, `follows_recommendation`, `actuals_confidence`, `geometry_path`, `reading_basis`, `approval`

It has one row per record, or one row per field for a single record, and never more than about a dozen rows.